During matches, a sports app generates play-by-play captions and pays a premium on Claude Opus 5 to get them sooner. The product owner asks what that premium tier costs after an upgrade.

The option is fast mode (`speed: "fast"`), which has its own prices. Claude Opus 5 in fast mode costs $10 USD per million input tokens and $50 USD per million output tokens. Claude Fable 5.2 in fast mode costs $16 USD and $80 USD.

For a weekend with 10 million input tokens and 1 million output tokens, that is $150 on Claude Opus 5 and $240 on Claude Fable 5.2, if token counts stay equal. Claude Mythos 5.2, available only to organizations verified through Anthropic's verification programs, has the same fast mode price as Claude Fable 5.2 on the Claude API.